**The `<target>___<tool>` naming pattern**

`<target>___<tool>` is how Amazon Bedrock AgentCore Gateway names the MCP tools it gives to agents in Claude Managed Agents on Amazon Bedrock (beta). The separator is three underscores. The first part is the name of the target, meaning whatever sits behind the gateway, such as an AWS Lambda function or your own MCP server. With a target named `tickets` and a tool named `search_tickets`, the result is:

```
tickets___search_tickets
```